**Finding a trial on the web by id, acronym or title**

To gather facts about one trial when neither a registry connector nor web fetch is available, a permitted web search has to stand in for the registry. The NCT id, an identifier of the form NCT01234567, is the query to use, joined by the acronym or the title as soon as either becomes known. Claude receives this instruction from reference/sources.md in the Clinical Trial Forecast skill, which Anthropic publishes in the anthropics/life-sciences repository.